Dmitri runs infrastructure for a small online shop and has been working with Claude Code on deployment scripts since lunch. He suspects the session is getting full, but he is guessing by how far he has to scroll, and he has no idea what is taking up the room.

Instead of estimating, he can type:

```
/context
```

This Claude Code command reports the state of the context, meaning Claude's working memory, whose space is finite. The output gives a high-level overview of the context size, names the categories that take up the most space, and includes a visual graphic of the breakdown.

With that picture, Dmitri can decide what to do next: `/compact` to summarize and continue with the deployment scripts, or `/clear` to remove everything before he begins a different task.